**Q: So a cease-and-desist letter landed in our inbox this morning and everyone's a bit rattled. What would receive mode in Anthropic's IP Counsel plugin do with it?**

Receive mode of the ip-legal cease-desist skill, part of the claude-for-legal repository, tells Claude to begin by asking for the incoming letter, which you can supply as a file path or as pasted text. Claude is then to assess the letter, identify your exposure, lay out options and write a triage memo with a recommendation. If the situation warrants it, the skill routes to creating a matter. You can pass the path directly:

```
/ip-legal:cease-desist --receive ~/Downloads/incoming-cd-acme.pdf
```